**Troubleshooting: a session transcript remains after the self-hosted worker finished**

*Symptom.* A self-hosted worker for Claude Managed Agents (beta) claimed a session, ran its tool calls and posted the results back. The worker process has since exited, or its per-session sandbox is gone, yet the session's transcript still exists.

*Cause.* This is expected. A Managed Agents session is a stateful resource, which means that it keeps its record over time. The transcript lasts until you delete it. The worker, the process on your infrastructure that claims queued work and runs tool calls, finishing its job is not a deletion.

*Fix.* Delete the transcripts that you no longer want. Treat deletion as a separate step from shutting down workers.

*Related misunderstanding: "Self-hosting should mean nothing is retained."* Zero data retention (ZDR) does not cover Claude Managed Agents. There is a single exception: self-hosted Managed Agents under Legacy ZDR. Both parts of that exception matter. Running your own workers without Legacy ZDR leaves you outside it.

*Related misunderstanding: "HIPAA eligibility follows the same exception."* It does not. Claude Managed Agents is not eligible for HIPAA, and that status extends to every Managed Agents sub-feature, self-hosted workers among them.

*Scope.* When you trace which calls these ZDR and HIPAA terms govern, look for three endpoints:

| Endpoint | ZDR | HIPAA |
| --- | --- | --- |
| `/v1/agents` | Not eligible, except self-hosted under Legacy ZDR | Not eligible |
| `/v1/sessions` | Not eligible, except self-hosted under Legacy ZDR | Not eligible |
| `/v1/environments` | Not eligible, except self-hosted under Legacy ZDR | Not eligible |